# Worked Example: One Session in the `sre-agent/` Breakout

A platform reliability engineer is working through Anthropic's Agent SDK workshop (`anthropics/agent-sdk-workshop`). She picks `sre-agent/`, the breakout exercise intended for people in observability, infrastructure or platform reliability. Its agent handles incident investigation, runbook execution and deploy correlation.

The whole loop has two moves: edit the Python file `config.py`, which holds the chosen components and the system prompt, then run the command below with the breakout's name in place of `<name>`.

```
./workshop breakout <name>
```

She follows the five-step cycle that the workshop recommends.

1. **Learn the scenario.** She reads what the breakout is about and gets to know the mock data.
2. **Get a baseline.** She runs the starting config without changing anything, so later runs have something to be compared with.
3. **Change one thing.** In `config.py` she makes a single edit. The choices include adding a sub-agent, tweaking the prompt and removing a tool category. For this round she tweaks the prompt.
4. **Re-run.** She runs the command again and asks whether the result is better or worse.
5. **Repeat.** She returns to step 3 with a new single change.

Steps 3 and 4 should take up most of the session. The kind of edit tends to shift as time passes. In a breakout, the selection of tools and sub-agents usually settles within the first 10 minutes, and tuning the prompt is the real work. Her early rounds may therefore add or drop components, while her later rounds are mostly rewordings of the system prompt, each followed by another run.